**Vertex support in the Anthropic TypeScript SDK: AuthClient and endpoints**

`AuthClient` interface support was added for Vertex in version 0.56.0 of the Anthropic TypeScript SDK, dated 2025-07-03, to make authentication more flexible. Two endpoint additions for Vertex followed in later releases. Version 0.58.0 (2025-08-05) added support for the global endpoint, and version 0.83.0 (2026-04-03) added support for the US multi-region endpoint.